**Q: Am I right that in the Claude Workspaces API, removing a rate-limit override uses the same endpoint as adding one?**

That's correct. The Set Workspace Rate Limits endpoint does both jobs: it sets or clears rate-limit overrides. The request is a `POST`:

```
POST /v1/organizations/workspaces/{workspace_id}/rate_limits/{rate_limit_id}
```

Note its scope. A call acts on one rate-limit group in one workspace, with `{workspace_id}` selecting the workspace and `{rate_limit_id}` completing the path. To review the workspace's rate limits before or after a change, use the companion List Workspace Rate Limits endpoint, which is a `GET` on `/v1/organizations/workspaces/{workspace_id}/rate_limits` without the trailing ID.